**I have a scheduled task in a Cowork project that I rarely open. Does it protect the project's history from our company's deletion period?**

Mostly. Where an organization deploys Claude Desktop with its own model provider and sets a period for deleting old chats and tasks, a scheduled task that is on keeps the project's chats and tasks, unless the organization has turned off scheduled tasks. A reminder still to come in one of the project's tasks or threads keeps them as well. The scheduled task's own past runs are handled differently. Claude Desktop deletes them one at a time according to their age, unless the project coordinator is on and can run on your computer.